A paralegal who joined a new legal team installed the contracts tooling this morning and wants to adjust a setting right away, though nobody has answered the setup questions yet.

If she runs `/commercial-legal:customize`, from the commercial-legal plugin in Anthropic's claude-for-legal repository, the skill tells Claude to begin by reading two files, the plugin config and the shared company profile one level up:

```
~/.claude/plugins/config/claude-for-legal/commercial-legal/CLAUDE.md
~/.claude/plugins/config/claude-for-legal/company-profile.md
```

When the plugin config is missing or still holds `[PLACEHOLDER]` values, Claude is instructed to say: "You haven't run setup yet. Run `/commercial-legal:cold-start-interview` first — customize is for adjusting a profile you already have." The cold-start interview is the first-run conversation that writes the team's practice profile. Customize only adjusts a profile that exists, so she completes the interview and then returns to make her change.